**Did the run exist? Sorting workflow failures by when they happen**

A `workflow_run.error` event in Claude Managed Agents can arrive with no run behind it, or it can come shortly before a run ends. Dynamic workflows, in which an agent writes a program that runs many agents, are in beta under the `managed-agents-2026-04-01` header. Timing is a useful way to group their failures.

*Refused at the start.* Two cases produce no run. When the session already holds its maximum of open runs, 10 by default with idle runs included, the server refuses another. The agent's tool call gets an error, and the event's `error.type` is `max_workflow_runs_error`. The server also enforces workflow limits whose values aren't published. A workflow that is over one of them at the start yields a `workflow_run.error` and no run.

*Reported, then possibly ended.* A run that crosses an unpublished limit later sends `workflow_run.error` and can then end with `unknown_error`. If the server finds after the start that the workflow breaks a rule other than a limit, the same event arrives and the run can end with `program_error`.

*Ended by a published limit.* A workflow that asks for more than 1,000 agents ends its run with `thread_limit_error`. A run that reaches its lifetime ends with `timeout_error`. The limit of 64 threads working at once belongs in neither group, since the run only holds off creating threads until one finishes.

*Ended by a failed thread.* `program_error` has a second origin. A thread can fail after its retries for a rate limit or an overloaded model are exhausted, and the workflow may let that failure end the run. The error then names no cause, so read the failed threads' events.